A corporate counsel has just generated a post-closing status update, and a colleague in business development asks her to forward it to an outside consultant. She pauses at the notice printed at the top.

Status reports from the integration-management skill in Anthropic's claude-for-legal corporate-legal plugin, produced with `--report`, open with a work-product header that differs by the user's role. A warning follows it. The warning explains that the report is derived from the purchase agreement, diligence findings, and post-closing integration records, and so takes on their protected status: "It inherits their privilege and confidentiality status — distribution beyond the privilege circle can waive privilege. Confirm the recipient list before sending."

Her next step, then, is to check who is on the recipient list before the report goes out.